**From "cheap, live" to "batch, distilled"**

How much an agent retains depends on which Claude Managed Agents primitive is involved, and Anthropic's "Agents that remember" workshop orders them along one line. At the "cheap, live" end, context is isolated and nothing carries over: this is the session. Files that persist, and that the agent reads and writes from one session to the next, make up the memory store. Consolidated recall, produced by reading transcripts and writing a new store, sits at the "batch, distilled" end under the name Dreaming.